**Worked example: adding a typing rule to a code review in Python**

A code review assistant built on the Claude Messages API is two user turns into a session when the team decides that every suggestion needs type annotations. With the Anthropic Python SDK, the application appends a mid-conversation system message, meaning an item in `messages` with `"role": "system"`:

```python
client = anthropic.Anthropic()

response = client.messages.create(
    model="claude-opus-5-6",
    max_tokens=1024,
    cache_control={"type": "ephemeral"},
    system="You are a code review assistant. Be concise.",
    messages=[
        {"role": "user", "content": "Review process() in utils.py for performance issues."},
        {"role": "assistant", "content": "For large inputs, consider a generator."},
        {"role": "user", "content": "Now review the calling code that invokes process()."},
        {
            "role": "system",
            "content": "From now on, every suggestion must include explicit type annotations.",
        },
    ],
)

for block in response.content:
    if block.type == "text":
        print(block.text)
```

The top-level `cache_control={"type": "ephemeral"}` argument switches on automatic prompt caching: each request caches the conversation so far, and the next one reads the unchanged prefix back. That argument matters because caching is opt-in. A request with neither this field nor an explicit cache breakpoint caches nothing and is billed at the regular input token price for the whole conversation, every time.

Because the typing rule is added at the end, the earlier turns do not change by a single byte. Whatever the previous request cached is read from cache again rather than reprocessed.

Running this exact snippet shows no cache activity, though. A conversation must reach the minimum cacheable prompt length before anything is stored, and these few lines fall short. Expect `cache_creation_input_tokens` and `cache_read_input_tokens` to be 0 until more turns accumulate.